While reviewing Terraform output, a newsroom's systems editor looks for where the choice about how Claude joins Slack conversations was made. She expects her workspace to be named and it is not.

The choice is the reply mode, the `reply_mode` setting for how Claude takes part in a channel. In the `anthropic_beta_claude_tag_slack_workspaces` data source of the Anthropic Terraform provider, currently in public beta, `items.sources.reply_mode` names the settings level that `reply_mode` comes from. That level is the channel when the channel stores one. With `include_inherited=true` and no stored mode, it is `default`.

Her workspace is not named because only a channel stores a reply mode and no settings level passes one on, so `items.settings.reply_mode` is always null on a workspace.

```hcl
data "anthropic_beta_claude_tag_slack_workspaces" "all" {
  include_inherited = true
}

output "reply_mode_source" {
  value = [for w in data.anthropic_beta_claude_tag_slack_workspaces.all.items : w.sources.reply_mode]
}
```